Bigdata.com's Claude marketplace listing includes tools named for search, screening and calendar events: `bigdata_search`, `bigdata_screen_companies` and `bigdata_events_calendar`. It also includes three entity and security tools, `find_entities`, `find_securities` and `get_securities`. Those last three are the only tools in Bigdata.com's list whose names do not begin with the prefix `bigdata_`.